**Laptop, server, or neither set up: matching the credential**

Continuing another organization's conversation in Claude Code or the Claude Agent SDK can return a 403 error until you authenticate as that organization. First clear any key or token from a different one, as it can override the rest. At your own machine, the fix is signing in. In unattended workloads like CI jobs and servers, it is that organization's Workload Identity Federation settings. Lacking both a sign-in and federation settings, fall back on one of its Developer API keys.